`user.tool_confirmation` precedes `user.custom_tool_result` whenever a Claude Managed Agents (beta) custom tool call has `evaluated_permission` set to `ask`. The confirmation names the `agent.custom_tool_use` event in `tool_use_id` and reports `allow` or `deny`. An approved call is then run and its output sent under `custom_tool_use_id`, while a denied call is never run. In this Python SDK code, `approved_by_user` and `call_tool` are your functions.

```python
allowed = approved_by_user(event.name, event.input)
client.beta.sessions.events.send(
    session_id,
    events=[
        {
            "type": "user.tool_confirmation",
            "tool_use_id": event.id,
            "result": "allow" if allowed else "deny",
        },
    ],
)
if allowed:
    result = call_tool(event.name, event.input)
    client.beta.sessions.events.send(
        session_id,
        events=[
            {
                "type": "user.custom_tool_result",
                "custom_tool_use_id": event.id,
                "content": [{"type": "text", "text": result}],
            },
        ],
    )
```